Few-shot prompting, which steers Claude by including examples in the prompt, gives the best results with 3–5 examples. The recommendation covers current Claude models, including Claude 4.6 and later models and Claude Haiku 4.5. Claude can also help build the set. A developer can ask it to evaluate existing examples for relevance and diversity, or to generate additional examples based on the initial ones.